**Q: My understanding is that Claude in Outlook or Excel can only ever work with the email or workbook on my screen. Is that right?**

That's not the limit. The Claude for M365 add-ins (Claude for Excel, PowerPoint, Word, and Outlook) support Connectors, which connect external tools so that Claude has context beyond the open file or email. A financial data connector such as LSEG is one common example.

With a direct Claude account sign-in, you enable connectors in your Claude settings. If you reach Claude through a third-party platform such as Amazon Bedrock, Google Cloud Vertex AI, Microsoft Foundry, or an LLM gateway, your connectors are instead the MCP servers your admin has configured. Custom connectors can introduce security risks, so review Anthropic's guidance before enabling one.